Remove a Telemetry Destination Workspace is a beta Claude API endpoint that removes one workspace from a telemetry destination's workspace list.

```
DELETE /v1/organizations/telemetry_destinations/{destination_id}/workspaces/{workspace_id}
```

In the path, `{destination_id}` identifies the OpenTelemetry destination registered for the organization, and `{workspace_id}` identifies the workspace to take off the list. The same path with the POST method adds a workspace instead.